A resume cap limits how many times client code resends a Claude API request after `stop_reason: "pause_turn"`, the signal that the server-side tool loop hit its iteration limit. It exists to prevent an infinite loop. A main loop that already appends the paused response and sends the request again needs no dedicated resume block, yet it still needs the cap. One Python pattern permits 5 resumes and then fails loudly:

```python
if response.stop_reason == "pause_turn":
    raise RuntimeError("giving up: turn still paused after 5 resumes")
```